**Is fast mode plus the Batch API a valid combination?**

*I want quick generation and the half-price rate together. Can I submit fast mode requests as a batch on the Claude API?*

No. Fast mode is one of three things that don't combine with batching; message threads and Claude Managed Agents sessions are the other two. Most other cost levers on the Claude Platform do work alongside it.

The Batch API is built for the opposite goal from speed. You accept that results may come back at any time within 24 hours, and in exchange every token in the request is billed at 50% off. That discount reaches tokens served from the prompt cache too, so a batched request with a cached prefix gets the reduction on those cached tokens as well.